Priya maintains a support agent for a furniture retailer. She has been saving the agent's configuration into dated text files on her laptop so she can see what it looked like before. The folder is now cluttered, and she doubts it is complete.

The Claude API can give her this list directly. List Agent Versions, a beta endpoint for Managed Agents, returns the versions of one agent. It is a GET request to `/v1/agents/{agent_id}/versions`, where `{agent_id}` is replaced with the agent's ID:

```bash
curl https://api.anthropic.com/v1/agents/$AGENT_ID/versions \
    -H 'anthropic-version: 2026-10-21' \
    -H 'anthropic-beta: managed-agents-2026-04-01' \
    -H "Authorization: Bearer $ANTHROPIC_API_KEY"
```

Each call covers a single agent. If Priya also wants the versions of her returns agent, she sends a second request with that agent's ID in the path. The versions arrive in the response's `data` array.